A developer building a data-cleanup bot for a museum catalog gave it built-in file and code abilities. Looking at the saved result, he sees a permission setting that he never wrote and wants to know where it came from.

The bot is an agent in Claude Managed Agents (beta), meaning a reusable configuration, and it uses the pre-built toolset `agent_toolset_20260401`. That toolset has a default permission policy, `always_allow`, which applies unless you configure one. Although he sent only `{"type": "agent_toolset_20260401"}` in `tools`, the response shows the default under `default_config`:

```json
{
  "type": "agent_toolset_20260401",
  "default_config": {
    "permission_policy": { "type": "always_allow" }
  }
}
```

If `always_allow` suits the catalog bot, he can leave the toolset entry as it is. If it does not, he has to configure a permission policy himself.